**The preview notice doesn't mention scripts after an administrator turned them off**

An administrator turns off scripts for SSH and WSL HTML previews, a user restarts Claude Desktop, and an HTML file from such a session opens in the Code tab's Browser pane under a notice that never mentions scripts. That computer is still running preview scripts. Look at whether Desktop is older than v5.1231.0, whether the key sits somewhere Desktop doesn't read it (such as the remote machine or the WSL distribution), and whether the value is anything other than the JSON Boolean `true`. The key to inspect is the managed setting `disableRemotePreviewScripts`.